"I built an entire music tech company with Claude" is the title carried in the web address of a Code with Claude session page on claude.com. The session describes a music technology company that is run from Estonia and has zero employees. Its short description opens with that point in four words, "Zero employees from Estonia," before it turns to the products the company is shipping and the kinds of work in which Claude was involved.